**Where `ANTHROPIC_BASE_URL` meets `ant` profiles**

The base URL is the host that receives Claude API requests. In the `ant` CLI it can come from the `ANTHROPIC_BASE_URL` variable, from the `--base-url` flag, or from a profile, which is a stored login with its own `base_url` setting.

For everyday inference, a profile's base URL follows its token into SDK scripts:

```sh
set -a; eval "$(ant auth print-credentials --env)"; set +a
python my_script.py
```

The output sets `ANTHROPIC_AUTH_TOKEN`, which the SDK picks up, and also `ANTHROPIC_BASE_URL` if the profile has one. The lines carry no `export`, which is why `set -a` surrounds them, and the short-lived token isn't refreshed once it sits in the variable.

A privileged token, one carrying the `org:admin` scope for organization administration, needs different handling when `ANTHROPIC_BASE_URL` names a proxy or gateway: it should never arrive there. Three measures cover the three places a host is chosen.

| Moment | Measure |
|---|---|
| Login | `ant auth login --profile admin --admin --base-url https://api.anthropic.com` (`--admin` needs `ant` 1.39.0 or later) |
| Stored setting | `ant profile set base_url https://api.anthropic.com --profile admin` |
| Each command | prefix it with `env -u ANTHROPIC_BASE_URL` |

The middle row exists because an existing profile retains the base URL of its first login.

This care is confined to one profile when privileged work lives on a dedicated `admin` profile and inference stays on an unprivileged one such as `default`, selected through `--profile` or `ANTHROPIC_PROFILE`. The login above makes `admin` the active profile, so activate another one afterwards.